**New to the Ruby SDK: what does `Anthropic::Client.new` authenticate with when given nothing?**

*My container template defines `ANTHROPIC_API_KEY` as an empty string, and a real token sits in `ANTHROPIC_AUTH_TOKEN`.*

Your token gets used, provided you are on the Anthropic Ruby SDK release for Claude API version `2026-10-21`. With no credential argument, the client picks the first of these it finds: `ANTHROPIC_API_KEY`, `ANTHROPIC_AUTH_TOKEN`, `ANTHROPIC_PROFILE`, the workload identity federation variables, and finally the active profile on disk. That order is the same as in earlier versions.

The new part is how blanks are treated. An empty `ANTHROPIC_API_KEY` or `ANTHROPIC_AUTH_TOKEN` now counts as unset, so the search continues past it. In earlier versions, an empty `ANTHROPIC_API_KEY` hid the token and every option after it.